Patterns from "Change tools or instructions without failing the prefix check" replace the history edits that invalidate Claude API `thinking` blocks. Claude Code applies them individually, taking a fresh measurement after each replacement. At the end you get a summary that pairs every cause with its change and shows counts from before and after. These are the Fix and Report steps of the `claude-api` skill subcommand `/claude-api preserved-thinking-migration`.